While on call for a hotel-booking chatbot, an engineer wants to confirm a Claude model's limits from a bare terminal, without opening the project or installing a library.

The Claude Models API answers plain HTTP. The model ID goes at the end of the `/v1/models/` path, and two headers accompany the request:

```bash
curl https://api.anthropic.com/v1/models/claude-opus-4-8 \
  -H "x-api-key: $ANTHROPIC_API_KEY" \
  -H "anthropic-version: 2026-10-21"
```

`x-api-key` carries the API key, read here from the `ANTHROPIC_API_KEY` environment variable, and `anthropic-version` is set to `2026-10-21`. The reply is JSON describing that one model, Claude Opus 4.8. It contains `id`, `display_name` (the friendly name), `max_input_tokens` (the context window), `max_tokens` (the maximum output tokens) and `capabilities`, a nested object in which features such as `image_input` carry a `supported` flag.